`/forecast` is the forecasting command in the Sales plugin for Claude. It generates weighted sales forecasts and lays out three scenarios: best, likely and worst. The input can take either of two forms, a CSV (comma-separated values) file or a description of the pipeline. As with every command in the plugin, it works standalone with web search and what the user supplies.

```
/forecast
```